**Several summaries, one to test**

A long agent run may condense its history repeatedly, leaving a developer with multiple summaries and a choice about which to examine. An early summary reflects only the turns before it, while the final one spans the largest share of the run. That wider coverage makes the final summary the one to check for preserved facts and lost specifics. The advice applies to compaction, the Claude API context edit of type `compact_20260112` (beta `compact-2026-01-12`), whenever its token trigger is crossed several times.